Creating, archiving and deleting a vault each have an event type in the Claude API's beta webhooks. In all three, `vault_id` tells a handler which vault triggered the event, and `organization_id`, `workspace_id` and the deprecated `id` accompany it. The `type` string separates them: `vault.created` belongs to `BetaWebhookVaultCreatedEventData`, `vault.archived` to `BetaWebhookVaultArchivedEventData` and `vault.deleted` to `BetaWebhookVaultDeletedEventData`.